Some OpenTelemetry collectors take traces on a path other than `/v1/traces`. For those, an Anthropic telemetry destination accepts a complete traces URL that the API uses unchanged, with nothing added to the end. Any path is permitted, but the scheme, host, and port have to match the destination's base `endpoint_url`, the length limit is 2,048 characters, and the base URL's other rules still hold. In the Anthropic Terraform provider this full URL goes in the `endpoint_url` argument of the `traces` attribute on `anthropic_telemetry_destination`.